Two agent jobs run at a coworking-space operator: one chats with walk-in visitors, and the other adjusts member invoices. To save setup time, the developer gave both a credential that reaches all of the company's Claude workspaces. That is the weak point, because access to several workspaces lets a workload act in any of them.

For Claude Managed Agents (beta), workloads with different trust levels belong in separate workspaces, and each workload should be limited to one. The first choice, where it is possible, is a Workload Identity Federation rule enabled only in that workspace. Otherwise, use an API key scoped to that workspace. Here the visitor chat and the invoicing job each get their own workspace and their own way to authenticate. Session budgets are no substitute, since they cap spending and do not limit what an agent does before the cap.